`This skill, command or hook and the arguments filled into it add up to more than 4,000,000 characters` is the Claude Code error for exceeding a size limit. The limit is 4,000,000 characters, and it applies to a skill, a command or a hook. What counts is the combined total: the skill, command or hook itself plus the arguments that get filled into it.